"How much faster will it get?" a product manager asks after engineers discover that the orders page calls the database once for every row in a loop. He has to set expectations with a client.

Anthropic's October 6, 2025 article "Optimize code performance quickly" answers that the gain depends on the starting point. The pattern his engineers found is called an N+1 query problem: database calls made inside loops. Eliminating N+1 queries, Anthropic says, can reduce response times from seconds to milliseconds, "often 10-100x improvements." The words "can" and "often" mean this is no guarantee. The article describes Claude Code, an agentic terminal coding tool, fixing N+1 problems with eager loading or batch queries and measuring query reduction and response time improvements, which would give him real figures to report.